Requests from a hotel concierge assistant pass through a company gateway, so its HTTP client carries a custom sign-in routine and a callback that logs each reply. The developer rebuilt the client object for the `anthropic` Python SDK 1.x and asks whether the attached pieces can be ignored.

They cannot. SDK 1.x replaced `httpx` with its fork `httpx2`, and converting only the outermost object given to `Anthropic(...)` is not enough. The project's own middleware moves as well: an `httpx.Auth` flow (the sign-in routine) re-bases onto `httpx2`, and so do the type annotations on `event_hooks` callables (the logging callback).

```python
import httpx2

class GatewayAuth(httpx2.Auth):
    ...

def log_response(response: httpx2.Response) -> None:
    ...
```

The `request` and `response` arguments that event hooks receive are now `httpx2` types with identical attributes, so hook bodies change only where they run `isinstance` checks naming `httpx` classes.